DeepSWE is a benchmark of 113 original long-horizon coding tasks across five languages, checked by program-based verifiers. Anthropic used it to test advisor pairings, in which an executor model does the work and consults an advisor model. A low-effort Claude Sonnet 5 executor with an advisor scored 23 points above the same executor alone. The runs used a client-side advisor loop, not the Claude Platform advisor tool.